A short page is not proof that you have reached the end of a Claude Enterprise group's roster. The Admin API includes only current members of the enterprise's organizations, so `data` can hold fewer entries than the `limit` you asked for while further results remain. Rely on `has_more` rather than on the entry count; `next_page` sits beside it in the response. The roster runs from oldest entry to newest, giving `user_id` and `email` for each person, and it comes from `GET /v1/organizations/rbac_groups/{rbac_group_id}/members`.